# Reference card: fast mode for Claude Fable 5.2 by platform

Fast mode is an option with its own pricing. How you turn it on for Claude Fable 5.2 depends on where the model is hosted.

| Where | How to request it |
|---|---|
| Claude API, Messages API requests | `speed: "fast"` |
| Claude Models on Google Cloud (Anthropic managed) | `speed: "fast"` |
| Claude Models on Google Cloud (Google managed) | `speed: "fast"`; prices come from Google Cloud |
| Microsoft Foundry, deployments hosted on Anthropic | Call a `claude-fable-5-2-fast` deployment, with no `speed` |
| Claude Managed Agents | Remove `speed: "fast"` |

Foundry is the outlier: fast mode there is selected by a dedicated model ID rather than by a request setting.

**Prices on the Claude API.** Fast mode for Claude Fable 5.2 is $16 USD per million input tokens and $80 USD per million output tokens, double its standard $8 and $40. Claude Opus 5.5 charges $8 and $40 in fast mode and $4 and $20 at standard rates. Standard Claude Fable 5.2 thus costs the same per input and output token as Claude Opus 5.5 in fast mode. A prompt cache read is priced at $0.20 USD per million tokens for each of these two models; other models have their own cache read prices.

**Claude Mythos 5.2.** It also accepts fast mode in Messages API requests, and the Claude API bills it at the Claude Fable 5.2 fast mode rates.

**When to strip the setting.** Whether the destination is Claude Fable 5.2 or Claude Mythos 5.2, take `speed: "fast"` out of Claude Managed Agents. Do the same on every platform or hosting option where fast mode availability doesn't include the destination model.